**DATE_DIFF, DATEDIFF and DATE_PART**

`DATEDIFF` appears under three dialects in the SQL dialect reference of the data-context-extractor skill (data plugin, Anthropic's knowledge-work-plugins repository), with two different signatures. Snowflake takes the unit first, then the start date, then the end date. Databricks/Spark SQL and MySQL take the end date and then the start date. BigQuery spells the function `DATE_DIFF` and puts the unit last. PostgreSQL/Redshift subtracts the dates and applies `DATE_PART`.

```
BigQuery:              DATE_DIFF(end_date, start_date, DAY)
Snowflake:             DATEDIFF(DAY, start_date, end_date)
PostgreSQL/Redshift:   DATE_PART('day', end_date - start_date)
Databricks, MySQL:     DATEDIFF(end_date, start_date)
```